Elena maintains an internal inventory tool that records every outside endpoint her company registers. She is adding a step that registers a trace collector with the Claude API and needs to know what to store from the reply.

A successful Create a Telemetry Destination request (`POST /v1/organizations/telemetry_destinations`, which registers an OpenTelemetry endpoint for the organization) returns HTTP 200 with an object whose `type` is `"telemetry_destination"`. Its top-level fields are:

- `id`, the unique ID (`tdst_...`)
- `created_at` and `updated_at`
- `delivery_health`
- `display_name`, null when none was set
- `endpoint_url`, exactly as registered
- `header_names`
- `state`
- `traces`
- `type`
- `workspaces`

Elena keys her inventory row on `id` and copies `endpoint_url`, `state`, and `workspaces` alongside it.